`keptData: false` in the result of `claude plugin uninstall --json` doesn't prove that a Claude Code plugin's data is gone. The value appears in two cases: when Claude Code deletes the data directory, `~/.claude/plugins/data/<id>/`, and when another installation is the only reason the directory remains. The second case arises because a plugin still installed at another scope or in another project keeps its stored options, secrets and data directory after the uninstall.